A school bus routing tool asks a coordinator to confirm each route change. After an error, the coordinator confirms a pending change, and the developer's code waits for a final notice of what went wrong. None arrives, and the agent carries on.

In a Claude Managed Agents (beta) session with async tools, where scripts make the agent's calls, a stopped thread goes idle with `requires_action` when a call waits on you. What follows depends on the stop.

After any stop other than the budget, no later idle event carries the stop's own reason, so the wait never ends. A subagent's thread doesn't terminate either, and the agent can continue after an answer or a message.

At the budget, the answer leads to the script continuing or the server ending it, and `budget_reached` follows once no script is open. Only that case justifies waiting for the reason.